**Q: I'm new to this and fairly sure I forgot to answer a few people in GoHighLevel. Can the Lead Follow-Up plugin tell me who, and how bad the delay is?**

It can, through a skill named `find-waiting-leads`. This skill, part of MakeBox's Lead Follow-Up for GoHighLevel plugin in the Claude marketplace, finds the GoHighLevel leads who are waiting for an answer. For those leads it gives two details: their last message and how long they have waited. Your situation matches what the skill is meant for, since its description covers questions about who is waiting, whom the user forgot to answer, and unanswered messages.